**Q: Could someone show the actual arithmetic for when Claude prompt caching beats sending the prefix uncached? I need it for a budget review.**

Express everything as multiples of base input price and assume a cache read of about 0.1×.

| TTL | Requests | Cached | Uncached |
|---|---|---|---|
| 5-minute | 2 | 1.25× + 0.1× = 1.35× | 2× |
| 1-hour | 3 | 2× + 0.2× = 2.2× | 3× |

On the 5-minute TTL, one write plus one read is already enough. The 1-hour TTL needs at least three requests: one write and two reads.

Treat 0.1× as an assumption, because the read price differs by model. Claude Opus 5.6 reads at 0.05× and Claude Fable 5.2 at 0.025×, and cheaper reads move these break-evens proportionally.